No test script is needed to watch a newly configured agent respond. From the page where the agent was set up, a developer can begin a test session, type messages to the agent and follow the event stream. Claude Managed Agents, which is in beta, offers this through the Claude Console, and the feature that does it is the inline session runner.